Practical impact is one of the grounds on which the Anthropic Python SDK can place a backward-incompatible change in a minor version. When a change is not expected to affect the vast majority of users in practice, the `anthropic` package may release it without raising the major version number. This departs from the Semantic Versioning (SemVer) conventions that the package otherwise generally follows. The test refers to the vast majority of users, so it does not promise that every application is untouched.